A podcast-transcript summarizer loads its list of backup Claude models from an environment setting. On the developer's laptop, a declined summary gets resent to a backup model. On the staging server, the same code returns the decline and tries nothing else. The staging setting turns out to be blank, so the list that reaches the SDK has zero entries.

That explains the symptom. The app uses client-side fallback, the beta middleware in the Claude Platform SDKs that retries a refused request on the fallback models that a developer lists. An empty fallback list turns the middleware off, and a middleware that is off never retries a refusal. The developer fills in the staging setting so that the list holds at least one supported model, such as `claude-sonnet-5-6`. She also confirms that requests go through the beta Messages method, such as `client.beta.messages.create`, because other calls aren't retried either.